# Four look-alike pairs in `/portfolio-status`, compared

The `/portfolio-status` skill, from the litigation-legal plugin in Anthropic's claude-for-legal repository, rolls up a counsel's matter log. Several of its checks resemble one another but differ in threshold or meaning.

## Stale matter and stale reserve

| | Stale | Stale reserve |
|---|---|---|
| Age test | `last_updated < today - 30d` | `last_updated < today - 60d` |
| Other condition | `status != closed` | `materiality == reserved` |

The longer threshold signals that recalibration of the reserve is likely overdue. A third date rule looks at a different field: a non-closed matter is overdue when `next_deadline < today`.

## Unresolved conflicts and overridden conflicts

Conflicts count as unresolved when a matter that is not closed has a `conflicts.status` of `pending` or `not-run`. An active override is reported separately, whenever `conflicts.override.by != null`. That second flag never clears automatically and persists until it is manually cleared.

## Categories with and without an exposure total

All four materiality categories get a count. Reserved and Disclosed also get a total midpoint exposure, whereas Monitored and None do not. According to the skill, those midpoints are rough figures and should be labeled that way. Stage is tabulated apart from materiality, across pleadings, discovery, dispositive motions, trial prep, settlement and appeal.

## Widening and narrowing the view

Run without flags, the skill excludes `status: closed`. One flag widens the scope: `--all` brings closed matters in. The rest narrow it. `--stale` keeps matters whose `last_updated` is more than 30 days old, `--risk=high` selects a band (`critical`, `medium` and `low` are the alternatives), `--type=employment` selects a matter type, and `--owner=[name]` selects by business, HR or comms owner.